**Q: Beginner here. My code calls `block.text` on every content block from the Python Agent SDK, and it breaks on the thinking ones. What am I missing?**

Text and thinking are separate dataclasses with different fields. `TextBlock` has exactly one field, `text`, a string. `ThinkingBlock`, used for models with thinking capability, has no `text` field. It has two strings instead, `thinking` and `signature`.

```python
@dataclass
class TextBlock:
    text: str

@dataclass
class ThinkingBlock:
    thinking: str
    signature: str
```

Check the type before you read a field:

```python
if isinstance(block, TextBlock):
    print(block.text)
elif isinstance(block, ThinkingBlock):
    print(block.thinking)
```

The tool blocks `ToolUseBlock` and `ToolResultBlock` have no `text` field either, so the same check protects you there.